**I was told that with preserved thinking, any tool missing from request one means starting a new conversation. Is that so?**

That's mistaken. The Claude API has two routes for a tool you learn of later, both in beta.

With the `inline-tools-2026-09-15` header, append a system message and define the tool in a `tool_addition` block inside it.

On a platform without that header, add the tool to the end of `tools` with `defer_loading: true`. A deferred tool stays out of Claude's context and the prefix check until something refers to it, so adding it isn't a change. Then offer it by name in a `tool_addition` block of a system message, sending the header `mid-conversation-tool-changes-2026-07-01`. From that reference on, updating or removing its entry in `tools` does count as a change.